To rewrite old Perl scripts, a code-migration tool feeds Claude files of very different sizes. Its author wrote a helper that estimates each file's length in tokens and subtracts that from the model's capacity to choose an output limit. The estimates drift, and the helper needs constant tuning.

The Claude Messages API makes that arithmetic unnecessary through the `model_context_window_exceeded` stop reason. The developer sets a large `max_tokens` and sends the request without calculating the input size. If `stop_reason`, the field explaining why generation ended, comes back as `model_context_window_exceeded`, the response filled the model's context window: Claude produced as many tokens as would fit alongside that input. Such a response should be treated as truncated, so the tool flags the converted file as incomplete. Requests that enable Resumable Messages (beta) handle this stop reason through that feature's steps instead.